**Comparison: What Claude Supplies and What People Decide in the legal-clinic client-intake Skill**

The client-intake skill belongs to the legal-clinic plugin in Anthropic's claude-for-legal repository and is run as `/legal-clinic:client-intake`. It helps law students at supervised clinics write up a new client's situation. On three questions, the skill separates the material Claude provides from the decision that follows.

| Question | What the skill supplies | Who acts on it |
|---|---|---|
| Does the clinic take the case? | A structured summary and a triage classification | The student analyzes; the professor decides |
| Is there a conflict of interest? | A flag | The professor reviews it |
| What happens next? | A next-steps decision tree | The lawyer picks a branch |

**Case acceptance.** The triage classification sorts a matter as Urgent, Time-sensitive, Standard, or May be out of scope. It is an input to triage, and the skill leaves acceptance itself to the student's analysis and the supervising professor's decision.

**Conflicts.** The conflict check looks at opposing parties, related parties, and positional conflicts, meaning cases that ask for something that would hurt another clinic client. Anything it finds is surfaced for the professor. Resolving the conflict is outside the skill's role.

**Next steps.** The decision tree that ends the output is defined in the `## Outputs` section of the plugin's CLAUDE.md. Its five default branches are draft the X, escalate, get more facts, watch and wait, and something else. Claude is told to adapt these options to the intake it has just produced, because the defaults are a place to begin and are not fixed.